**Q: I looked all through Advanced settings for the model and permissions of my Claude Code Desktop scheduled task and found nothing. Where are they, and what happens if I skip them?**

Look at the instructions box, where you write what Claude should do when the task runs. Its toolbar holds both the permission mode selector and the model selector.

The permission mode governs permission prompts during the task's runs, and it is configurable per task. You aren't forced to pick one: if you leave the permission mode unchanged, runs use your Claude Code settings. Change it in the toolbar when this particular task should behave differently from those settings.